**Briefing: the Google Cloud BigQuery listing in the Claude marketplace**

*What it is.* Google Cloud BigQuery has an entry in the Claude marketplace on claude.com, at claude.com/marketplace/plugins/bigquery-connector. The entry presents BigQuery as an integration that can be added to Claude, and it carries an "Add to Claude" link that opens in a new tab. Its tagline reads "BigQuery: Advanced analytical insights for agents."

*What it says the connector is for.* The listing opens its description with an instruction: "Integrate analytical data into your agent workflows to achieve superior business results." The method it describes is a connection between a user's agents and BigQuery. With that connection in place, according to the listing, the user can provide actionable insights directly to the agents. The agents are therefore the stated recipients of the insights, which matches the words "for agents" in the tagline.

*How far the analysis is meant to go.* The listing also invites users to move past standard analytics. It points to BigQuery's advanced features as the way to generate "higher-value intelligence," and it names forecasting as its one example of such a feature.

*How to read these statements.* The phrases "superior business results" and "higher-value intelligence" are the listing's own description of what the connector offers. The short description gives no measurements or customer results alongside them.